**Q: Our vendor's identity provider insists on a client secret. I assumed I'd paste it into Client secret in the Enterprise Admin Console, same as any provider. Right?**

Only if the client is a Google Desktop-app client. For a Claude Desktop managed MCP server, the **Client secret** field is for that client type, and its secret begins with `GOCSPX-`. A Google **Web application** secret has the same prefix but is confidential, so create a **Desktop app** client. For any identity provider, you can use **Client secret helper script**: enter the full path of a script on the device that prints the secret. Fill in one of the two fields, not both. If a configuration file sets both, the script wins. Either field also requires **Authorization server**.